A grocery meal-kit planner copied a sample trigger and now summarizes its chat after just a few exchanges. It also measures size from input tokens alone. Anthropic's Python example of background compaction (Claude API beta `compact-2026-09-04`, select models), where Claude summarizes history while the chat continues, starts a compaction request only when three conditions hold:

```python
conversation_tokens = response.usage.input_tokens + response.usage.output_tokens
if (
    conversation_tokens > COMPACT_AT_TOKENS
    and turn < len(QUESTIONS)
    and pending is None
):
```

The conversation must exceed the threshold, the current turn must not be the last in the `QUESTIONS` list, and no compaction request may be pending. Output tokens belong in the sum because the next request sends that reply as well. The example's `COMPACT_AT_TOKENS = 2000` is low on purpose so a short conversation compacts; the planner should set it near its real input budget, leaving room for turns that arrive meanwhile.